**Q: What's the blast radius in srt-proxy when the decider sends a bad frame or crashes? One request, or everything?**

Everything. The decider is the separate process that rules on each request for srt-proxy, the standalone proxy of Anthropic's Sandbox Runtime. A protocol violation in either direction kills the link between them. Violations include a malformed frame, a verdict for an id nothing waits on, and a second `need_body` (the verdict that asks to see the request body, allowed once per request). Every pending and later request is answered 503, and the proxy shuts down.

A crash is handled the same way. When the decider's stream ends, pending requests get 503 and the proxy exits. srt-proxy never forwards a request with no decider.